**I like to keep several terminal tabs open. Can I spread the no-gap MCP tunnel steps for Claude Enterprise across them?**

Keep everything in one shell, in the install's deployment directory. The Docker Compose procedure runs an old and a new project side by side and tracks their names in two shell variables:

```bash
OLD=$(docker compose config | sed -n 's/^name: //p'); NEW=mcp-tunnel-$(date +%s)
```

`OLD` is the running project's name, read from `docker compose config`. `NEW` is `mcp-tunnel-` followed by a timestamp from `date +%s`. Later commands choose their target with `-p "${NEW:?}"` or `-p "${OLD:?}"`, as in `docker compose -p "${NEW:?}" logs mcp-proxy`, so they depend on the variables set in that shell. The last step unsets both.